**Counting back from submission day: a schedule for a Linked billing app**

A Linked billing app lets customers link organizations that pay for the Claude API requests billed to them. The feature is in beta as part of Claude Platform OAuth, and publishing requires the Admin role. This schedule works backward from the day of submission.

**More than two days ahead: start the DNS work.** A DNS change can need as long as 48 hours. On the app's page in the Claude Console, the checklist's **Prove your domain** step lets you set the homepage and collect the DNS record early. Confirm three things about the homepage: it's set, its domain is yours and not one shared by a hosting service, and you can modify the domain's DNS records. The last condition drops away if your organization has proven the domain already.

**The day before: run two technical checks.** Client authentication must be configured, because publishing is blocked without it. Every redirect URI must use the homepage's hostname, minus a leading `www.`, or a subdomain of it. URIs on `localhost`, `127.0.0.1`, or `[::1]` are exempt. The rule is also lifted when previously proven domains cover the homepage and all non-local redirect URIs.

**Submission day.**

1. Save pending edits on every tab; the Console won't publish otherwise.
2. Click **Submit for review** on the app's page.
3. Complete whichever parts the dialog box displays: **Prove your domain**, **Include your connectors**, and the checkbox for the Linked Billing Terms (the Linked Billing Beta Terms).
4. Click **Submit for review** again to finish.